In the pitch-agent plugin of Anthropic's anthropics/financial-services repository, the ib-check-deck skill's IB Terminology Reference sets investment banking (IB) wording for deals. It replaces "they bought the company" with "the company was acquired". It replaces "big deal" with "transformative transaction". For "good fit" it offers two options, "strategic fit" or "compelling strategic rationale".